To keep Claude off a particular website no matter what other settings say, a Team or Enterprise owner adds that site to the Claude in Chrome blocklist, which extends protection past the categories Claude blocks by default. To state which websites Claude may reach through the browser extension, the owner adds them to the other list, the allowlist.